**Q: When we stop using our S3 bucket with Enterprise Frontier Safeguards, does it get emptied? I assumed disconnecting wipes everything.**

Disconnecting doesn't empty it. Data stays in a customer-owned bucket after you stop using it with Enterprise Frontier Safeguards (EFS, in beta), and how it leaves depends on the kind:

- **Transcripts and Safety Cases** that are already in the bucket remain until the bucket's lifecycle rules expire them.
- **Sealed Safety Data** remains after you remove Anthropic's access, until you delete it yourself.

While the bucket shows as **Draining** in the Claude Console, meaning a workspace used it before and none does now, leave the bucket and its lifecycle rules in place.